A vocational instructor wants students to practice in a 3D simulation while he teaches them live over Zoom. He needs the controls kept simple, and his developer worries that the integration may differ from one version to the next. The training/education simulation scenario in the Zoom plugin's Unreal Meeting SDK skill covers both concerns. The partner-built plugin for Claude is in Anthropic's knowledge-work-plugins GitHub repository.

Learners join via an Unreal experience. Session controls and overlays are simplified in Blueprint, the Unreal layer that the skill associates with low-code UI interactions, which answers the instructor's wish for simple controls. The developer's worry is met by the scenario's last point: a fallback path exists for wrapper/API differences across versions. The project plan should therefore include that fallback path along with the simplified Blueprint controls.